Headless 360 is the server through which the `crm-autopilot` skill in Anthropic's small-business plugin reaches Salesforce. The owner adds it as a custom connector, and it exposes four tools: `discover`, `describe`, `dispatch_readonly` and `dispatch`. No delete operation exists, so the skill's Salesforce path cannot delete records. The skill's reference file, `salesforce-fields.md`, lists deletion among the things this path cannot do, with the words "No operation exists; the skill never wanted one."